The sandboxed Bash tool in Claude Code runs Bash commands with filesystem isolation and network isolation, and it is one of the built-in protections against risks in agentic systems. It is configured with this command:

```
/sandbox
```

Turning sandboxing on restricts Bash commands at the operating system level, which a permission prompt such as the working directory boundary does not do.